The dedicated Amplitude user, the account signed in for Claude Tag's Amplitude connector on the **Sign in to Amplitude as Claude** route, is the place to look when requests are refused. A sign-in can succeed while Claude still reports that Amplitude denied a request. The admin should then check that user's role and project access in Amplitude, because both apply to every request Claude makes through the connector.